# The local copy of a marketplace in Claude Code

Claude Code installs plugins from marketplaces, and it keeps a copy of each added marketplace's catalog on your machine. Several plugin messages make more sense once you know that this copy exists.

Consider an install, which can run inside a session or from the shell:

```text
/plugin install <name>@<marketplace>
```

```shell
claude plugin install <name>@<marketplace>
```

If either command answers `Plugin "<name>" not found in marketplace "<marketplace>"`, the plugin name is absent from the catalog copy on your machine. The same message can appear when the marketplace hasn't been added at all. When the message says so, follow the step it gives. When it doesn't, run `claude plugin marketplace update <marketplace>` in your shell. The reply `Marketplace '<marketplace>' not found` means that you need to add the marketplace first.

Auto-update is one way the copy is refreshed. For a marketplace with auto-update on, each session checks the git host for new commits in the background. A check that can't reach the host leads Claude Code to attempt a new clone. Offline, the new clone fails as well, and the failed refresh recurs every session. The existing checkout remains in place.

Problems don't always show up while the install command runs. When a plugin or its marketplace can't be found, read, or trusted, the related message can appear later on the **Errors** tab of the interactive `/plugin` panel. It can also show itself as an empty **Discover** tab in that panel.